**The edits Code Simplifier makes**

Code Simplifier, a plugin in the Claude plugin marketplace, is an agent whose listing names four kinds of change. It reduces nesting depth, which is the number of levels of blocks placed inside other blocks. It eliminates redundant code. It improves the names of variables and functions. It also replaces nested ternaries, meaning inline conditional expressions placed inside one another, with clearer conditional structures like switch statements. The listing says these refinements preserve all original functionality and behavior.